An agent can be told what an attached memory store holds through a piece of free text that goes into its system prompt once the store is attached. Because the agent reads it, the wording should serve the agent, as in "Runbooks the agent reads before acting and extends with what it learns." The limit is 1,024 characters. In the Anthropic Terraform provider, this text is the optional `description` argument on `anthropic_beta_memory_store`.